**Q: I want Claude to be able to look up tickets in our tracker by itself. How does a Claude Code mod give it that ability, and how does Claude know when to use it?**

Add a tool. Call `$.tool.register` in your `session.start` hook with a `name`, a `description` and an `inputSchema`:

```javascript
on('session.start', async ($, e, next) => {
  await $.tool.register({
    name: 'ticket',
    description: 'Look up a ticket by its id and return its title and status',
    inputSchema: { type: 'object', properties: { id: { type: 'string' } }, required: ['id'] },
  })
  return next(e)
})
```

Claude reads the `description` and decides from it when to call the tool. The `inputSchema` is a JSON Schema for the arguments Claude has to send, here one required string named `id`. The lookup itself goes in a `tool.call` hook filtered to the tool's full name, which for a plugin named `my-mod` is `mcp__my-mod__ticket`.